A developer at a freight company maintains a tool that summarizes shipping paperwork. It calls Claude in Python through `AnthropicVertex`, the client for Claude Models on Google Cloud (Google managed), the offering that Google operates as part of Google Cloud's Agent Platform. She wants to change the client's `region` value, so she has been guessing location names and sending test requests to see whether her model answers. She also keeps a handwritten note of when the model might be withdrawn.

Google Cloud publishes both answers. Its "Anthropic Claude models on Agent Platform" page lists which Claude models each region offers, along with their retirement dates:

https://docs.cloud.google.com/gemini-enterprise-agent-platform/models/partner-models/claude

Before editing the code, she can confirm there that the target region carries her model. The same page supplies the model's retirement date, which replaces her note and tells her when to schedule a move to another model.